**My big fear is converting everything, having it fail, and losing a month. How does Anthropic's COBOL approach avoid that?**

Anthropic's approach to COBOL modernization executes one component at a time, with validation at each step. During implementation, AI translates COBOL logic into modern languages, creates API wrappers around the legacy components that stay in place, and builds scaffolding so that old and new code can run side by side during the transition. Each step either succeeds and is validated, or fails and is corrected while the scope is still small. Anthropic says this means there are never massive changes in flight whose failure would force a rollback of weeks of work.